**Delegate Methods Reference (Zoom plugin, Windows Video SDK): its summary advice**

The Delegate Methods Reference in the Zoom plugin for Claude covers the `IZoomVideoSDKDelegate` callbacks of the Zoom Video SDK for Windows and supplies a C++ template class named `MyDelegate`. Its summary advises copying that template and implementing all methods. For basic functionality, it says to focus on session, user, video and audio events. The template opens like this:

```cpp
class MyDelegate : public IZoomVideoSDKDelegate {
public:
    void onSessionJoin() override {
        // Called when successfully joined session
    }
```